Hannah Brandt has just become the Primary Owner of an architecture firm's Claude Enterprise organization. Her predecessor left no notes. She has three questions about every security setting: what it is set to now, what it should be set to, and where she goes to change it.

The security center, a page in Organization settings that entered beta for Claude Enterprise on November 5, 2026, is laid out around those questions. It presents Claude's security settings as controls. For each control, it shows the current value, the recommended value where there is one, and a link to the setting. Hannah reads the current value, compares it with Anthropic's recommendation, and follows the link when she wants to make a change. A recommended value is shown only where one exists, so she shouldn't expect to see one beside every control.